Releases that are versioned automatically, a switch for deployment, linked issues and a protected main branch are repository features that one Claude marketplace plugin offers for WordPress projects. The same listing adds a fifth item, WordPress skills for Claude. These five claims come from the marketplace listing for WP Repo Standard, a plugin whose repository standard is that of wordpress-plugin-boilerplate.